**Empty, omitted or extra: how a Claude Tag plugin update is read**

An empty list and a missing field mean different things when you change a Bundle's plugins. The first, like `null`, wipes the list, while the second leaves it alone. A filled list replaces what was there, counting a repeated ID once, and an extra body field earns a `400`. Each client writes the empty list its own way:

```text
JSON  []
Go    []string{}
Java  List.of()
CLI   --plugin-id '[]'
```

These rules govern `plugin_ids` in Update Bundle Plugins, part of the Claude Tag API beta for Claude Enterprise organizations.